**Duplicate rows? Same project ID, same tag value, repeated. Do I need to dedupe?**

Those rows aren't duplicates, and the repetition is expected. In Usage and Cost Analytics API reports by project and project tag (beta, header `analytics-usage-cost-2026-08-24`), a project repeats with an identical ID and tag value in two situations.

The first is a request that sets `time_bucket_width`, which gives each period its own row. That parameter is `timeBucketWidth` in Java and PHP, and `TimeBucketWidth` in C# and Go. The second is a request that groups by another dimension too, which gives each combination its own row. Review those two settings in your request to see what separates the rows.